The owner of a six-person job shop is at his phone with no files at hand. He wants to finish setup today and perhaps send records next week, once his bookkeeper finds them.

The document intake step of the `onboarding` skill in the Claude for Manufacturing plugin allows both. It is skippable: saying "I don't have any of that" ends the step, and every later question is then asked of him directly, with no file-based answer to confirm.

It is also re-runnable. When the records turn up, he can say "Here's more", and the step runs again over the new files only. Files supplied on an earlier pass are not part of that re-run.